While writing an internal wiki page, a technical writer named Amara links to a handy reusable Claude Code helper that Anthropic's developer relations team shared on GitHub. She wonders whether it will stay at that address, and where readers should look if it is gone one day.

The helper is a skill in the `skills/` directory of anthropics/claude-code-playground. Skills there are shared as-is and may later move to one of two other repositories:

- anthropics/skills, home of official example skills and the Agent Skills spec.
- anthropics/claude-plugins-official, home of installable plugins.

A move is described as a possibility, not a promise. Amara can keep her link and add a note telling readers to check those two repositories if the skill is no longer in the playground. Her note can also mention that the playground is not an official Anthropic product and offers no support.